Subscription scope determines which Claude Managed Agents (beta) webhook endpoints receive an event. Each endpoint lists the `data.type` values it is subscribed to, and an event goes only to endpoints subscribed to its type at the moment of emission. If none is subscribed then, the event is never delivered. A later subscription doesn't backfill it, so subscribe to a type ahead of needing it.